A vendor of clinic software runs Claude features in an organization that processes protected health information (PHI). It has a Business Associate Agreement (BAA) with Anthropic, and a developer expects that agreement to clear the way for putting staff prompts under extra safeguards.

The BAA doesn't do that for Enterprise Frontier Safeguards (EFS), which is in beta. On Claude Platform, accepting the EFS terms grants access only to organizations that don't process PHI, and holding a BAA with Anthropic leaves that condition in place.

The developer also considers moving to a cloud platform. With a BAA, EFS is not currently available on Claude Models on Google Cloud (Google managed) or on Amazon Bedrock. When planning where staff use of Claude should live, the vendor needs to know that EFS access through the terms on Claude Platform depends on the organization not processing PHI.